**Q: Before I approve the consent screen, what's the exact list of Graph permissions that Claude asks for on a personal Microsoft account?**

Claude's Microsoft 365 connector requests twelve Microsoft Graph permissions for a personal account, an option on Free, Pro, Max, and Ultra plans:

- Profile and continued access: `User.Read`, `offline_access`
- Mail: `Mail.Read`, `Mail.ReadWrite`, `Mail.Send`
- Mailbox settings: `MailboxSettings.Read`, `MailboxSettings.ReadWrite`
- Calendar: `Calendars.Read`, `Calendars.ReadWrite`
- Files: `Files.Read.All`, `Files.ReadWrite.All`
- People: `People.Read`

Separately from those twelve, sign-in requests `openid` and `email`. You consent for your own account, with no admin step. Note that the list includes write and send permissions, and write tools are available once the account is connected.